Keys need a workspace that retains data, and that requirement explains one refusal an administrator can meet while attaching a customer-managed encryption key (CMEK) to a Claude workspace. The refusal says that keys can only be attached to workspaces in the organization "that have inference data retention enabled." It points to an organization that uses legacy zero data retention, known as Legacy ZDR. To clear it, switch the target workspace to **Standard data retention** before attaching the key.